**Adding a new Claude workspace to a workspace-limited AWS KMS key**

When a new Claude Platform workspace should use a customer-managed encryption key (CMEK) whose AWS KMS policy lists allowed workspaces, the steps run in a fixed order. Create the workspace with no key. Next, put its identifier into the key policy. Attach the key only after that. An existing workspace follows the same rule of policy first, attachment second. The identifier involved is the workspace's compartment ID.